Anyone who contributes to the Anthropic SDK for Python agrees to a license for their work through the act of contributing. The term is set out at the end of CONTRIBUTING.md in the anthropics/anthropic-sdk-python repository, which refers to the `LICENSE` file there. The license that contributors accept for their contributions is the Apache License, Version 2.0.